**A "nested repository" message when deleting an agent view session**

Being told that a worktree contains a nested repository, with no offer to delete again and remove the directory anyway, was what any submodule checkout produced in Claude Code before v2.1.274. It arose in agent view (research preview) after git or a `WorktreeRemove` hook failed to remove a session's worktree. Claude Code v2.1.274 began inspecting the submodule. One verified as free of uncommitted changes to tracked files no longer stood in the way of the offer. Uncommitted work in a checked-out submodule was treated as uncommitted changes, with that submodule named in the message.